Network transfer costs on a Google Cloud Storage bucket can be affected by where the traffic originates, and Anthropic accesses your bucket from Anthropic's regions. That matters when picking the bucket's account and region, a decision made ahead of setting up Enterprise Frontier Safeguards (beta) on Claude Models on Google Cloud (Anthropic managed). Anthropic charges nothing for the feature. Storage, key operations, reads, writes and applicable transfer appear on your cloud provider's bill.